# Decision guide: keep or replace gateway authentication keys in Claude Desktop on 3P

Administrators who run Claude Desktop on third-party (3P) against a self-hosted LLM gateway may find deprecated settings in their configuration. Every deprecated item below keeps working, and no end date has been set for any of them.

**Is `inferenceGatewayAuthScheme` set to `"sso"`?**
That value is deprecated. Use `inferenceCredentialKind: "interactive"` in its place. The key itself (since 1.3036.0) is still current, and it controls how the gateway credential travels: `bearer`, the default, sends an `Authorization: Bearer` header, while `x-api-key` sends an `x-api-key` header.

**Do devices authenticate with a static key?**
Then `inferenceGatewayApiKey` (string, since 1.2581.0) is the right place for it, and it is not deprecated. Confirm that the auth scheme matches the header your gateway reads.

**Does the configuration contain `inferenceGatewayOidc`?**
This object describes an external identity provider for gateway sign-in. Its replacement is `inferenceIdpOidc` combined with `inferenceCredentialKind: "external-idp"`.

**Does it contain `inferenceGatewayOidcAuthFlow`?**
This key chooses between browser and broker sign-in. Its replacement is `inferenceIdpAuthFlow`, used together with `inferenceIdpOidc`.

**Can every desktop read the new keys?**
`inferenceIdpAuthFlow` and `inferenceIdpOidc` exist since 2.7032.0. Switch only once every desktop in the fleet is on a release that reads them. A mixed fleet stays on the original keys until the older devices are updated.

**Does the gateway run its own sign-in?**
If it does, and it serves `<baseUrl>/.well-known/oauth-authorization-server`, leave `inferenceGatewayOidc` unset.